**What priority should a stalled tunnel rollout alert get?**

*Setting up paging for our Claude Enterprise MCP tunnel on Helm. I planned low priority, since old pods keep serving when a rollout hangs.*

Raise it. A rollout that doesn't finish should be corrected immediately, because the old pods serve only until they restart.

Have the responder start from the status of one of the new pods, as each status leads to a different fix. `Pending` is a simple example: a rollout adds a pod, so check that the cluster has room for it. For a status with no specific fix, `kubectl -n mcp-tunnel describe pod <pod>` names what to correct before you apply the change.